When zero data retention is a requirement for your use of Claude Opus 5.6, the right move on Claude Models on Google Cloud (Google managed) is a conversation with your account team at Google Cloud or Anthropic. Do not clear the model's 403 error by enabling the setting that the error names. That setting makes your Claude Opus 5.6 prompts and responses accessible to Anthropic, and it is called data sharing.